Zero data retention (ZDR) for an end customer who applied to Anthropic directly takes effect only once the platform serving them on the Claude API moves their traffic. Approval makes the end customer eligible, but requests still sent through the platform's workspace with 30-day retention don't get ZDR. When the user profile's data retention exemption status is `active`, the platform sends the requests through its workspace with ZDR. It also tells the end customer that ZDR applies only after this move.